**I'm calling `/v1/organizations/webhooks` over raw HTTP, while my coworker uses the SDK. Do I need any extra header that she doesn't set?**

You do. Organization webhooks are in beta on the Claude API, and each request that manages them must carry this header:

```
anthropic-beta: webhooks-2026-10-07
```

It applies to every call under `/v1/organizations/webhooks`: listing, creating, getting, updating, and deleting endpoints, plus replacing a signing secret. Your coworker doesn't write it herself because Anthropic's SDK adds it automatically, and the CLI does the same. When you build the HTTP request yourself, including the header on each call is your job.